Hana keeps a wiki table of every URL path that her ski-resort booking agent calls, with a short note on how data is handled for each. The agent remembers guests' boot sizes between visits, and three rows in the table are still blank.

The agent is built on Claude Managed Agents with memory stores, the beta feature that preserves information across sessions. The data handling status given for memory stores applies to these endpoints:

* `/v1/agents`
* `/v1/sessions`
* `/v1/environments`

The same note fits all three rows. They are not eligible for HIPAA, a status that covers all Managed Agents sub-features. They are also not eligible for zero data retention (ZDR), except for self-hosted Managed Agents under Legacy ZDR. She can add that sessions are stateful resources whose transcripts persist until deleted.